Dispatchers at a courier company report that their routing assistant rejects new messages with a `529` error, although old conversations still load. The developer on call is tempted to retry and wait.

For self-hosted Claude Managed Agents on Docker Compose, `529` errors on requests that write data call for an immediate check of Docker's disk. On Linux, one way to look is:

```bash
df -h
```

Session volumes sit on the same disk as the database. Once that disk is full, PostgreSQL can stop within minutes, and reads then fail as well, so the old conversations would stop loading too. A full disk means that the developer has to free space and restart PostgreSQL.

If the disk still has room, the server might be under load. In that case, retry the request.